**A glossary export and a sensor log, both in CSV**

Two comma-separated files can call for different handling in the Claude API. A glossary that Claude should simply read can be pasted into the message, or stored through the Files API under an explicit `text/plain` type, as this Python upload does:

```python
uploaded = client.files.upload(
    file=("glossary.csv", open("/path/to/glossary.csv", "rb"), "text/plain"),
)
```

A sensor log meant for data analysis rather than reading belongs with the code execution tool. It is uploaded and then passed in through the `container_upload` block.